**Q: My understanding is that the ICD-10-CM Coding Skill comes with its code lookup tools already included, but that the whole thing is still experimental. Correct?**

Correct on both points. The ICD-10-CM Coding Skill is part of the Claude for Healthcare plugin, and that plugin bundles the ICD-10 Codes connector, which provides the skill's lookup tools out of the box.

The plugin's README labels everything in it experimental and under active development. It is provided as-is for evaluation against test/sandbox systems. It is not validated for clinical use, it is not a medical device, and it should not drive patient-care or coverage decisions without qualified human review. Those warnings cover the ICD-10-CM skill along with the rest of the bundle.